**Starting a Zoom data export or deletion and reviewing the history**

To ask Zoom for a data export or a data deletion through the Accounts API, a client sends a `POST` to the requests path. To see the history of data requests, it sends a `GET` to that same path.

```http
POST https://api.zoom.us/v2/data_requests/requests
GET https://api.zoom.us/v2/data_requests/requests
```

According to the Accounts reference in the rest-api skill of the partner-built Zoom plugin (knowledge-work-plugins repository), the first call carries the operation ID `CreateDataAccessRequest` and the second is named `GetDataRequestsHistory`.